**Q: Can I see how often developers accept or turn down the file changes Claude Code suggests?**

Yes. The Claude API's beta List User Activity endpoint (`GET /v1/organizations/analytics/users`) reports this in `claude_code_metrics.tool_actions`, broken out per Claude Code file modification tool. There are four entries: `edit_tool`, `multi_edit_tool`, `notebook_edit_tool` and `write_tool`.

Each entry has `accepted_count`, the number of tool proposals accepted, and `rejected_count`, the number of tool proposals rejected. For example, `claude_code_metrics.tool_actions.write_tool.rejected_count` tells you how many proposals from the write tool a user rejected. For an acceptance rate, divide a tool's `accepted_count` by the sum of its two counts. The endpoint requires a Claude Enterprise plan and an API key with the `read:analytics` scope.